The address list at https://claude.com/.well-known/sail is best used as an automatic feed for a website's rules about Claude-Agent traffic, which is the traffic from Anthropic-hosted browsers that some Claude products use for user-directed tasks. Anthropic recommends updating rules from this file automatically and advises against hardcoding the IP addresses. The reason is that the addresses may change over time.